**Jamf Marketing and Enterprise Transformation with Claude**

Jamf's Marketing department had 62.5% of its submitted Claude use cases in production, one of the highest conversion rates in the company, according to Anthropic's case study. Live use cases included competitive intelligence, SEO optimization, personalized social content at scale and AI-powered live chat. In Enterprise Transformation, a 15-person team of strategic program managers, creators of Claude Skills represented 60% of licensed users.